Before approving a prompt edit for a concert-ticketing assistant on the Claude API, its developer wants to see the conversation where seat upgrades supposedly went wrong. The rationale only paraphrases it, and every case was run several times.

During eval hill-climbing, the analyzer subagent that proposes each round's change must make its evidence checkable. For every trace it cites, it quotes the relevant lines verbatim and appends the trace file path, where `<vN>` is the round's variant directory and `<k>` is the rep, or repeated run:

```
<vN>/traces/<case_id>_rep<k>.json
```

If `report.html` was built by the full viewer, the analyzer adds a deep link as well:

```
report.html#tab=transcript&ex=<case_id>&cmp=<vN>&rrep=<k>
```

One click on that link opens the exact rep. When the report came from the lite builder, the quote and the file path are the citation.